**CMEK with Google Cloud KMS: products and conditions**

CMEK, short for customer-managed encryption keys, can use a Google Cloud KMS key in three products: Claude Platform, Claude Enterprise, and Claude Models on Google Cloud (Anthropic managed). The organization has to meet three conditions beforehand. CMEK is turned on for it, its Compliance API is on, and it has Anthropic's approval for Access Transparency.